A trailing `*` in `subject_prefix` decides whether an Anthropic federation rule matches one SPIFFE ID or many. In Workload Identity Federation for the Claude API, a complete ID without the asterisk, such as `spiffe://prod.example.com/ns/inference/sa/worker`, pins the rule to that single workload. A path ending in the asterisk, such as `spiffe://prod.example.com/ns/inference/*`, takes in every workload registered under the `inference` namespace. Pick the narrowest form that still fits the use case when writing the rule's `match` block.

```json
"match": {
  "subject_prefix": "spiffe://prod.example.com/ns/inference/sa/worker",
  "audience": "https://api.anthropic.com"
}
```